Whether an endpoint is subjective or objective guides the blinding argument in a protocol written with Anthropic's clinical-trial-protocol skill (anthropics/healthcare): subjective endpoints point toward blinding to reduce bias, and objective ones can allow open-label conduct. How long the study runs is argued from similar trials, disease natural history and how soon an effect is expected. Both arguments appear in subsection 4.2, Scientific Rationale for Study Design.